**A stream reports its opening speed after another model finishes it**

Suppose a streamed Claude API request begins at fast speed and a fallback model steps in partway after a refusal. The speed reported still comes from the stream's first event, so it says nothing about how the later model ran, and no field supplies that information. The field involved is `usage.speed`, which is otherwise the place to check which speed served a request.